The draft skill of the legal-clinic plugin, in Anthropic's claude-for-legal repository, requires a disclosure line in every output regardless of which pedagogy posture (`assist`, `guide` or `teach`) the supervisor has chosen. The wording Claude is told to include is: "**Pedagogy mode: [assist/guide/teach]** — set by your supervisor's guide. This means I [description of what the student did vs what the skill did]." The first bracket takes the active posture, and the second takes an account of how the work was divided.